**Two callers, two checks: verifying an MCP tunnel connector in Claude Enterprise**

In Claude Enterprise, an MCP tunnel lets Claude reach a Model Context Protocol (MCP) server through a tunnel hostname such as `docs.abc123.tunnel.anthropic.com`. An Owner adds the server to claude.ai as a connector. When the server uses OAuth, each sign-in involves two callers. The member's browser opens the authorization endpoint, which is the identity provider's sign-in URL. Claude calls the metadata, the token endpoint and any dynamic client registration endpoint.

This division decides where a test can run. A tunnel hostname accepts connections only from Claude, so no browser can load one. The authorization endpoint therefore has to be public or on a corporate network that the device is on. A tester picks a device that can reach that endpoint, opens their own connector settings in claude.ai and connects the connector there. If the endpoint is `https://sso.example.corp/authorize` on the corporate network, the test device has to be on that network.

The result is visible in claude.ai. Once the tester has signed in and approved access, a working setup shows the connector as connected.

The MCP server's tools have a check of their own. To confirm them in addition to the OAuth sign-in, test the tunnel with a tool call. Full verification thus has two parts:

| Part | Action | What it checks |
| --- | --- | --- |
| 1 | Connect from your own connector settings, sign in and approve access | OAuth sign-in through the tunnel |
| 2 | Test the tunnel with a tool call | The MCP server's tools |